PR Steward's environment and credentials should be limited to what it needs to build and test your code, and the time to limit them is before you list a bot for this Claude feature. An environment's setup script can run on the pull request's branch before Claude Code launches. If the script installs the repository's dependencies, the code of the dependency that the bot updated can run before PR Steward starts work.